SEP-2106, a Final Model Context Protocol (MCP) proposal created 2026-01-06, cites OpenAPI as precedent for loosening tool schemas. OpenAPI 3.0 used an "extended subset" of JSON Schema with custom restrictions, such as requiring `nullable: true` instead of allowing `"null"` as a type. OpenAPI 3.1 then accepted breaking changes in order to align fully with JSON Schema 2020-12. The result was better tooling compatibility and less ecosystem confusion.